**What am I supposed to come away with after the "Why do we need AI Fluency?" lesson on Claude Academy?**

The lesson, part of the "AI Fluency: Framework & Foundations" course, sets two learning goals. First, you should understand what AI Fluency means and why it matters in today's rapidly evolving technological landscape. Second, you should be able to recognize three emerging ways that people collaborate with AI: Automation, Augmentation and Agency. A quick self-check afterward is to explain AI Fluency in your own words and then say which of those three modes describes a given interaction, such as handing an AI a specific task versus configuring it to work independently for you.